**My JWT library already validates signature, issuer, audience and expiry on Claude Tag identity tokens. That proves the token is from my company, doesn't it?**

No, a token can pass all four checks and still belong to another organization. One issuer, `https://identity.anthropic.com/agents`, serves every Claude Tag organization, so the issuer and signature only show that Anthropic issued the token. The audience doesn't settle it either: every organization's AWS tokens share `sts.amazonaws.com`.

Only the `sub` claim, which names one agent in one organization, or the `tenant` claim, which holds your Claude organization ID, says whose token it is. Every verifier, trust policy and attribute condition you write for Federated agent access must include that check, and JWT libraries don't perform it for you.